Pet owners using a veterinary clinic group's Claude support chatbot keep asking it to move appointments and look up opening slots, which it cannot do yet. The developer's first idea is to build a second and third bot with a routing layer in front.

A lighter option comes earlier: add more tools to the existing prompt and see whether that achieves the required functionality. Tool use gives Claude access to a company's APIs so that it can take action on behalf of customers, and the additions can include prompt chains. Here the clinic group would add one tool for finding slots and another for rescheduling, then test the result.

Adding tools sits beside prompt engineering as a less exhaustive option to consider before adding architectural layers. Routing through a separate intent classifier is meant for chatbots with incredibly varied tasks, and its extra Claude call can increase latency.